`claude-sonnet-4-5-20250929` identifies Claude Sonnet 4.5, a model that is no longer available on the Claude API, Claude Platform on AWS, Claude Models on Google Cloud (Anthropic managed) or Microsoft Foundry. Its retirement on those four platforms took place on Nov 30, 2026. One exception is recorded: `bedrock-runtime` on Amazon Bedrock still serves the model, because Amazon Bedrock sets its own schedule.